A warehouse supervisor wants Claude to turn his shift notes into a standard handover report, and he asks what steps lie between his idea and something dependable. The `skill-creator` skill, part of the skill-creator plugin in anthropics/claude-plugins-official, describes building a skill (reusable instructions for Claude) as an iterative loop.

First he decides what the skill should do and roughly how. A draft is written. A few test prompts are created, and Claude, with access to the skill, is run on them. Claude then helps him evaluate the results both qualitatively and quantitatively. The skill is rewritten from his feedback and from any glaring flaws that the quantitative benchmarks reveal. This cycle repeats until the result is satisfactory. The final step is to expand the test set and try again at larger scale.